**Did half-right answers get partial credit in the Claude Cookbook RAG evaluation?**

They got none. The Claude 3.5 Sonnet judge in the recorded run of the Claude Cookbook's retrieval augmented generation (RAG) guide, published July 2, 2024, gave a true or false verdict, and it returned false whenever a critical piece of the reference answer was left out.

One answer named the text delta but referred only vaguely to "other delta types" instead of naming `input_json_delta`, so it failed. Another gave June 20, 2024 for Claude 3.5 Sonnet but omitted May 30, 2024 for tool use, though the question asked for both. Contradictions failed too: an answer claiming that some example code did not directly evaluate tone or style was rejected, partly because the reference said the code evaluated exactly that.